Setup and teardown code is scattered across the Windows video app that Oleg has inherited at a property firm running remote viewings. He wants one clear place each for turning on the microphone and camera, tidying up after a call, forgetting a departed guest, and dealing with faults.

The Zoom Video SDK for Windows has a callback for each on `IZoomVideoSDKDelegate`, its event interface. `onSessionJoin` is called once the session has been joined successfully, and it is where the app starts audio/video and subscribes to self. `onSessionLeave` is where it cleans up resources. `onUserLeave` is where it cleans up user resources. `onError` is where it handles errors.

```cpp
void onSessionJoin() override {}
void onSessionLeave() override {}
void onSessionLeave(ZoomVideoSDKSessionLeaveReason reason) override {}
void onUserLeave(IZoomVideoSDKUserHelper* helper,
                 IVideoSDKVector<IZoomVideoSDKUser*>* userList) override {}
void onError(ZoomVideoSDKErrors errorCode, int detailErrorCode) override {}
```

`onSessionLeave` has two overloads, one without a reason and one with, and Oleg implements both.